**Q: Reviewing srt's TLS termination. My understanding is that plaintext never sits on a port or socket file that some other process could attach to. Correct?**

Correct. Under `network.tlsTerminate`, Anthropic Sandbox Runtime (srt) hands the decrypted connection to an HTTP server that never listens. It opens no per-tunnel listener and no per-tunnel socket file, so another process has nothing to connect to. Each request on the connection passes through `filterRequest` and the credential hooks, then goes upstream over a separate, certificate-verified TLS connection. The decrypted traffic and any credentials injected into it stay inside the SRT process, and they leave it only re-encrypted, bound for that verified upstream.